A purchasing coordinator at an aerospace machine shop is helping set up the Claude for Manufacturing plugin and wonders what supplier-side information the setup interview will want from her. Group 8 of the interview run by the plugin's `onboarding` skill covers four things. It records the standards the plant is certified to, such as ISO 9001, AS9100 or IATF 16949, each with its revision. It collects the standard quality clauses the plant imposes on suppliers: material certs, first article inspection, PPAP submission level and right-of-access for audits. It gathers standard commercial terms covering payment, freight, packaging, liability and tooling ownership. Finally, it lists approved suppliers by commodity, with bar stock, castings, black oxide and heat treat as examples. She can expect to supply these largely as documents she already keeps.